The founder of a small homework-help startup plans to buy a ready-made filter to screen what students type. She asks whether a larger education company has tried that route and how it went.

MagicSchool, a K-12 AI platform, started that way. Before building its Claude-powered moderation layer, it used off-the-shelf third-party systems to flag student messages. Keanon O'Keefe, MagicSchool's Senior Product Manager for AI Trust, Safety, and Quality, described the shortfalls to Anthropic. As the company grew and reviewed more message threads, it saw that the systems did not always handle context appropriately. They could not specialize to MagicSchool's specific educational use cases. The team ended up fighting both false positives (harmless messages that were flagged) and false negatives (concerning messages that were missed) across various categories. That account is O'Keefe's report of MagicSchool's own experience.